**Why a cloned repository can't enable Code Mode**

Cloning a repository never switches your Claude Code sessions to Code Mode, the experimental, off-by-default feature where Claude makes tool calls from JavaScript. The reason is that Claude Code disregards `CLAUDE_CODE_EXPERIMENTAL_CODE_MODE` when it appears in a project's settings files. If you want Code Mode each time you start a new session, the setting belongs in your user settings:

```json
{
  "env": {
    "CLAUDE_CODE_EXPERIMENTAL_CODE_MODE": "1"
  }
}
```

Put that `env` block in `~/.claude/settings.json` and launch `claude`, using v2.1.323 or later.